**Q: Two of my Claude Managed Agents deployments share one memory store, and I'd like each one's agent to use it differently. Is there somewhere to explain that for each deployment?**

Yes, the optional `instructions` field on the `memory_store` resource. In the Claude Managed Agents beta, it holds per-attachment guidance that tells the agent how to use that store, so each deployment's attachment can carry its own text. The text is rendered into the memory section of the system prompt and can be at most 4096 characters long.

```json
{
  "type": "memory_store",
  "memory_store_id": "memstore_...",
  "instructions": "Record each day's order totals here."
}
```

Put this entry in the `resources` array of the deployment. The returned deployment object includes `instructions` on the memory store entry as an optional string or null.